A training coordinator plans onboarding material built in Claude: an interactive quiz that calls Claude itself, a page that pulls from the company's connected tools, and a narrated screen walkthrough. Before she starts, her administrator checks what is allowed.

The Compliance API endpoint `GET /v1/compliance/organizations/{organization_id}/settings` reports the enforced state, and three true/false settings apply to these artifacts.

`ai_powered_artifacts_enabled` (admin setting "AI-powered artifacts") tells whether artifacts can use Claude. `artifact_connectors_enabled` ("Enable artifact connectors") tells whether artifacts can use connectors. `artifact_motion_record_enabled` ("Record in Motion") tells whether members can record their screen, camera and microphone and add the recording to a Motion artifact.

The quoted labels can change and can differ between organizations. The response also leaves out limits from a member's role, so it describes the organization and not the coordinator's own access.